**Decision guide: a subagent thread is parked on a pending tool call**

This guide covers Claude Managed Agents multiagent sessions (beta, `managed-agents-2026-04-01`), where a coordinator delegates to subagents in child threads. A child thread blocked on `requires_action` is waiting on a pending tool call, such as an approval or a custom tool result from your client. You have three ways forward.

**Answer the call** when the work should continue. The request was cross-posted to the primary thread, and you reply with `user.tool_confirmation` (using `tool_use_id`) or `user.custom_tool_result` (using `custom_tool_use_id`).

**Interrupt the thread** when you want the pending calls closed out. Send `user.interrupt` with that thread's `session_thread_id`, which confines the interrupt to the one thread. Each pending call receives an error tool result reading `"Tool execution was interrupted before completion. Please retry."`, and `session.thread_status_idle` is emitted again with `stop_reason: end_turn`. The server moves straight to that state without sampling the model.

**Archive the thread** when you are done with it. No interrupt is needed beforehand, since archiving requires an idle thread and `requires_action` qualifies as idle. Interrupting first is necessary only for a thread that is actually running.

**First ask whether the thread belongs to a dynamic workflow run.** Dynamic workflows let an agent start a run for work with many pieces, and a run has threads of its own. Those threads differ on two of the options above. Interrupting one follows separate dynamic-workflow rules rather than the behavior described here, and archiving one is not possible while its run remains open, even if the thread is idle.